# `App`, the MCP Apps browser client

`App` is the in-frame JavaScript client of the MCP Apps SDK; an MCP App's HTML (interactive UI rendered inside a Claude conversation) loads it to talk to the host. A `<script type="module">` can import the prebuilt bundle from unpkg.com, so no bundler is needed. The version in the URL, `1.7.5` here, must match the installed `@modelcontextprotocol/ext-apps` version. The sandbox blocks this import unless the resource lists `https://unpkg.com` in `_meta.ui.csp.resourceDomains`, and production servers should self-host or bundle the script.

```html
<script type="module">
  import { App } from "https://unpkg.com/@modelcontextprotocol/ext-apps@1.7.5/dist/src/app-with-deps.js";
  const app = new App({ name: "Dice View", version: "1.0.0" });
</script>
```